**Six mistaken beliefs about async tools in Claude Managed Agents**

Async tools (beta, on select models) let an agent continue while short scripts, run on Anthropic's servers, call its tools and wait for the results.

*"Every session should have them."* When all of an agent's tool calls are short, a session without async tools is simpler. Developers who run their own tool loop should use async tools on the Messages API, not the Managed Agents feature.

*"Async calls can run forever."* Each call keeps its time limit. The exception is a call that runs as an MCP Task.

*"My client will see script events."* No event shows a script or a script's output. A call that runs produces the event types that it would produce in any other session. The order is what differs: events from the agent's other work can land between a call and its result.

*"A script closes when its code finishes."* Completed code is only half of the condition. The script stays open while any of its calls is open, and a call is open until it has a result. The other way for a script to close is for the server to end it.

*"When the agent halts, its scripts end too."* A stop halts the agent and usually leaves its scripts open. Stops come from the budget, a refusal and many errors.

*"Nothing is kept afterward."* Sessions are stateful resources, and transcripts persist until you delete them. The feature is not eligible for zero data retention (ZDR), except for self-hosted Managed Agents under Legacy ZDR.